# `transcript_path` and `agent_transcript_path` in `SubagentStop` input

`transcript_path` and `agent_transcript_path` both appear in the input of a Claude Code `SubagentStop` hook, which runs when a subagent has finished responding. They point to different files. `transcript_path` is the main session's transcript. `agent_transcript_path` is the subagent's own transcript, stored in a nested `subagents/` folder. The two fields look like this:

```json
{
  "transcript_path": "~/.claude/projects/.../abc123.jsonl",
  "agent_transcript_path": "~/.claude/projects/.../abc123/subagents/agent-def456.jsonl"
}
```